An accountant reviewing a small business's contractor filings receives, in one Anthropic sample, a document that opens with summary counts, such as five candidates and two missing W-9 forms. A 1099-NEC candidates table follows, showing each payee's total paid, sources, W-9 status and notes. After it come a missing W-9 action list, a PayPal payment processor note and a next-steps checklist. Marked "For review by your accountant · Not tax advice," this is the prep list produced in the year-end example of the Small Business plugin's tax-season-organizer skill.